An internal tools engineer has been asked which actions Claude would have available if the company connected its knowledge base, so he can explain the setup to his manager.

For a company using Guru, the Claude marketplace listing spells out the answer. The Guru MCP Server, which links Claude to company knowledge held in Guru, provides six tools:

```
answer_generation
create_draft
search_documents
update_card
list_knowledge_agents
get_card_by_id
```

The engineer can hand his manager this exact set. The names include `search_documents` and `get_card_by_id` alongside `create_draft` and `update_card`, which fits the listing's description of Guru as a way to "search and interact with" company knowledge. The remaining two are `answer_generation` and `list_knowledge_agents`. The listing is at claude.com/marketplace/plugins/guru.